A staff engineer is setting up an architecture-review helper. She wants its memory tied to the project, and she wants to set how much reasoning effort this particular helper applies to its reviews.

Both settings live in `AgentDefinition`, the TypeScript Agent SDK type that configures a programmatically defined subagent, and both are optional. `memory` picks the agent's memory source, which can be `'user'`, `'project'` or `'local'`. `effort` sets the agent's reasoning effort level. It accepts one of five named levels, `"low"`, `"medium"`, `"high"`, `"xhigh"` or `"max"`, or an integer.

```typescript
const architect: AgentDefinition = {
  description: "Use to review architecture proposals",
  prompt: "You review system designs and list risks.",
  memory: "project",
  effort: "xhigh"
};
```

Because the fields belong to the definition, another helper in her application can use different values, such as `effort: "low"`.